"Chat and Cowork unified" is the Claude Enterprise setting behind unified Claude, the experience that merges chat and Cowork. It exists at two levels, the organization and the role, and the helpdesk checks that it is on at both when an employee doesn't see the new experience. That check comes second. The first step is asking the employee to refresh the Claude app.